Students in a language-tutoring app on Claude Fable 5.1 pause 10 to 15 minutes to finish a worksheet, then resume a long lesson conversation. The developer is about to pay extra to store each conversation for an hour.

On Claude Fable 5.2, Claude Fable 5.1 and their Mythos counterparts, a cheaper route usually exists. Claude prompt caching bills a 1-hour TTL (time to live) write at 2× the base input price, while a cache read on these models costs 0.025×. For 5-60 minute gaps, the app can stay on the default 5-minute TTL and send a keep-alive: the previous request, re-sent with `max_tokens: 0` shortly before the entry would expire. Each one refreshes the timer for the price of a read.

This beats the 1-hour TTL unless pauses regularly approach an hour. The keep-alive needs `stream` off, and requests with structured outputs or in Message Batches should use the 1-hour TTL.